**What's left of the Claude 4 generation?**

*We standardized on 4.x models and can't move everything at once. Which ones remain Active, in date order?*

Five remain Active (fully supported and recommended) on Anthropic-operated platforms such as the Claude API:

| Model | Retires not sooner than |
| --- | --- |
| `claude-haiku-4-5-20251001` | October 15, 2026 |
| `claude-opus-4-6` | February 5, 2027 |
| `claude-sonnet-4-6` | February 17, 2027 |
| `claude-opus-4-7` | April 16, 2027 |
| `claude-opus-4-8` | May 28, 2027 |

These dates are tentative lower bounds, and none of the five has a deprecation date. Don't extend the list by analogy: `claude-opus-4-5-20251101` is Deprecated, and `claude-sonnet-4-5-20250929` is Retired. Partner-operated platforms like Amazon Bedrock keep their own schedules, so status can differ there.